Since an anonymous sell-side teaser cannot carry the company's name, its header uses a deal code name such as "Project [Name]". A short sector descriptor accompanies it, with "Leading Specialty Industrial Services Platform" given as an example, and the header also bears the words "Confidential — For Discussion Purposes Only". These three elements are the header specified by the teaser skill in the Investment Banking plugin of Anthropic's GitHub repository anthropics/financial-services.